Drivers using a fleet-inspection checklist assistant on Claude Sonnet 5.5 mostly tap through quickly, but before about one turn in ten they crawl under the truck for a while. Those sessions cost more than expected. The 5-minute prompt cache expires during such gaps and the conversation is written again, so the 1-hour duration fits. In Anthropic's September 24, 2026 triage measurement on Claude Sonnet 5.5 at `high` effort, with pauses of 6 to 32 minutes before 10% of turns, the 5-minute setting cost 54% more than the 1-hour setting on average, from 36% to 73% more across three runs. With 5% of turns paused the average gap was 5%, within run-to-run variation, because that draw's pauses fell on small prefixes. Counting how often gaps exceed 5 minutes tells the developer which case applies.